**`claude plugin validate` and unquoted `${CLAUDE_PLUGIN_ROOT}`**

`claude plugin validate` is the Claude Code command that checks a plugin for problems. In version 2.1.281 (September 23, 2026) it gained a warning for shell-form hooks that leave `${CLAUDE_PLUGIN_ROOT}` unquoted. The reason was practical: the unquoted variable breaks on plugin paths that contain spaces. That release also changed plugin hook-failure errors so that they named the offending plugin.

```bash
claude plugin validate
```

```text
${CLAUDE_PLUGIN_ROOT}      unquoted in a shell-form hook: warned
"${CLAUDE_PLUGIN_ROOT}"    quoted
```